Whether a user must log in separates the two ways of authenticating for Zoom Team Chat. With no user login, the client_credentials flow produces a token limited to bot actions, which is how the Zoom Chatbot API works. With user login and consent, the OAuth authorization_code flow produces a token limited to that user's data, and per the Zoom Plugin's API Selection Guide this is the method of the Zoom Team Chat API.